Once an AI pilot at a life sciences organization has succeeded, it can be expanded across the business through structured rollout programs and centers of excellence. Anthropic's three-step adoption approach, described in its Enterprise AI Transformation Guide for Life Sciences, ends with this expansion and gives it the name "Scale impact."